How many people in an organization were weekly active users of Claude Code is reported in `claude_code_weekly_active_user_count`. The same naming pattern yields daily, weekly and monthly counts for eight prefixes: `claude_code_`, `claude_design_`, `claude_tag_`, `chat_`, `cowork_`, `chat_cowork_unified_`, `office_agent_` and `science_`. One more field, `science_entitled_user_count`, sits beside them. All of these appear in the daily entries of the Claude API's beta Get Activity Summaries endpoint, `GET /v1/organizations/analytics/summaries`, which Claude Enterprise organizations call with a `read:analytics` API key.